**So my agent chats back just fine on self-hosted Claude Managed Agents (Docker Compose), but once it tries to run a bash command it hangs forever. Where should I dig?**

Check whether any worker is polling the environment. In the Compose stack, workers are the components that run each session in its own sandbox container, where tool calls execute. With no worker polling, the agent can reply while its tool call never finishes. View the workers' log with:

```bash
docker compose logs sandbox
```

If the log has a message naming `CMA_DOCKER_SOCKET`, a worker exited because it couldn't reach the Docker daemon's socket. If the workers turn out to be running, all 10 of them may be taken by other sessions, which leaves your tool call waiting for a free one.